A Claude Opus 5.5 executor paired with a Claude Fable 5.1 advisor carries a latency cost, as seen on Anthropic's internal agentic-coding benchmark. The executor performs the task and consults the advisor for guidance. Those consultations are the source of the delay: each task gains about one or two additional frontier-model calls, and every one of them lies on the task's critical path.